Marcus built an approval pop-up for an agent that copies order details from web pages into a desktop form. The pop-up prints the text to be typed as it is, so any characters that don't render on screen would pass his coworkers unnoticed.

His agent uses the beta computer toolset (`computer_toolset_20260801`) in the Anthropic Python SDK, whose `confirm` callback is asked before each call. That callback should show the approver the tool and its input with every invisible character escaped. The model (`claude-sonnet-5-6` in his agent) may be relaying screen content, and what the approver reads must be what runs. Python's `json.dumps` fits, because it escapes every non-ASCII and control character:

```py
import json
from anthropic.tools.computer import BetaComputerConfirmContext

def confirm(context: BetaComputerConfirmContext) -> bool:
    return ask_user(f"Allow {context.member}?\n{json.dumps(context.input.to_dict(), indent=2)}")
```

`ask_user` is his pop-up, and it must return `True` for the call to run.